**What a token-counting call looks like in a trace**

A request to the Claude API's `POST /v1/messages/count_tokens` endpoint can be traced on both sides. The Anthropic SDK emits an OpenTelemetry span, and the Claude API's span for that request nests beneath it, with nothing further below. Span kind and parent are determined exactly as for `anthropic.messages.create`: as request spans, the SDK's is `CLIENT` and the API's is `SERVER`. Both spans carry the name `anthropic.messages.count_tokens`.